**Reading tool descriptions before trusting a server**

A tool description carrying instructions unrelated to what the tool does is grounds for removing the whole server. Spotting that requires reading the tool list before you depend on a Model Context Protocol (MCP) server. Most clients, though not necessarily all, can display the description of each tool. To see the full set of exposed tools without involving a model at all, use the MCP Inspector.